A developer who wants to write a custom agent loop, or who needs fine-grained control over how Claude is prompted, should choose direct model access, which Anthropic provides through the Messages API. When the job is instead long-running or asynchronous, the better match is a ready-made harness that can be configured and that runs on managed infrastructure. That second option is Claude Managed Agents (beta). These are Anthropic's two routes for building with Claude, each suited to different use cases.